Someone who wants to hear from the teams behind Claude, or to watch keynotes and demos after they took place, can turn to a set of replayable recordings. They were captured in San Francisco in 2026, at the event called Code w/ Claude 2026 San Francisco. On claude.com, the recorded content is summarized as "Keynotes, demos, and conversations with the teams behind Claude."